**Q: Before heading to a conference, I started a Claude Code cloud session from my terminal, asked for tests covering my last three commits, and shut my laptop. I never pushed those commits. The GitHub repo has the Claude GitHub App installed. Did closing the lid break it?**

Closing the lid wasn't the problem. A cloud session runs in a cloud VM, so it keeps going with the laptop shut. The trouble is the three unpushed commits. With the Claude GitHub App installed, a session started from the terminal clones your GitHub remote at your current branch and doesn't copy your local checkout. Those commits exist only on your laptop, so Claude can't see them and can't write tests for that work. Push the commits first, then start the cloud session.